**Q: Doesn't the example deployment orchestrator only figure out how to roll back once something has already broken?**

No. In the sample `enterprise-devops` plugin, from the plugin-structure skill of Anthropic's plugin-dev plugin, the deployment-orchestrator agent works out its rollback strategy in the Planning phase, the first of its five phases. That phase has four tasks: analyze deployment requirements, identify service dependencies, generate a deployment plan, and calculate a rollback strategy. Services are not deployed until the third phase, Execution, so the strategy exists before anything has been deployed. The later Rollback phase, which runs only if needed, is where the agent detects failure conditions and executes the rollback plan.